**How do I express the timing for a scheduled agent, and how fine can it go?**

*Want a Claude Managed Agents deployment to run Fridays at 8 PM New York time. Also curious whether I can schedule down to the second.*

The deployment's `schedule` field takes a cron `expression` and a `timezone` given as an IANA identifier. Fridays at 8 PM in New York looks like this:

```json
{"type": "cron", "expression": "0 20 * * 5", "timezone": "America/New_York"}
```

The expression is standard POSIX cron, ordered minute, hour, day-of-month, month, day-of-week. Seconds aren't available, because minute-level granularity is the maximum. Scheduled deployments are a beta feature that uses the `managed-agents-2026-04-01` header.